# Decision guide: which Claude features do you need for gift shopping?

Gift planning with Claude can involve several features. Choose them by what you are trying to do.

**You only want ideas.** Use a plain conversation with Claude. Brainstorming gifts has no required context or setup, and you can begin without web search or any extension.

**You want real products and current information.** Use Web Search, which lets Claude look things up online. With it enabled, Claude can find specific products, check whether local stores have them, and surface ideas based on current trends and reviews. If you have the new Claude experience, do not look for a switch: it has no web search toggle, and Claude searches the web when doing so helps.

**You suspect someone already told you what they want.** Use Claude for Desktop on a Mac and install two extensions, Read and Write Apple Notes and Read and Send iMessages. With them installed, Claude can search your notes and messages for hints you have forgotten, such as your mom mentioning a particular bird feeder or your son texting about an album he loves.

**You have chosen the gifts and need to get them.** Use Claude in Chrome, which can buy items, book pickup and coordinate with others.

| Need | Feature |
|---|---|
| Brainstorm ideas | Claude, no setup |
| Products, local availability, trends, reviews | Web Search |
| Forgotten hints in notes and texts | Read and Write Apple Notes, Read and Send iMessages (Claude for Desktop on a Mac) |
| Buying, pickup, coordination | Claude in Chrome |